A junior lawyer at a software company is under pressure to get a letter out to a reseller over a material contract dispute. The intake notes exist, but nobody has filled in the part about strategy. Can Claude just start writing?

Under the demand-draft skill in the claude-for-legal litigation-legal plugin, it should not. The skill first loads the intake file:

```
~/.claude/plugins/config/claude-for-legal/litigation-legal/demand-letters/[slug]/intake.md
```

Claude is told to refuse if that file is missing or, for material demands, if its strategic block is empty. The junior lawyer has to complete the strategic block first. The skill then loads `~/.claude/plugins/config/claude-for-legal/litigation-legal/CLAUDE.md`, which supplies the team's demand-letter practice, its house style and the seed-doc table used later to pick a template.